**Recipe: fetch a leftover file with a second request (code execution tool, Python SDK)**

Suppose a first Claude API request had Claude build a spreadsheet at `/tmp/budget.xlsx`, outside `$OUTPUT_DIR`, the per-command directory whose top-level files are returned. The spreadsheet remains in the sandbox container, so a follow-up request can collect it.

```python
import anthropic

client = anthropic.Anthropic()
tools = [{"type": "code_execution_20250825", "name": "code_execution"}]

first = client.messages.create(
    model="claude-opus-5-6",
    max_tokens=4096,
    messages=[{"role": "user", "content": "Build a sample budget spreadsheet at /tmp/budget.xlsx"}],
    tools=tools,
)

second = client.messages.create(
    model="claude-opus-5-6",
    max_tokens=4096,
    container=first.container.id,
    messages=[{
        "role": "user",
        "content": 'Run: cp /tmp/budget.xlsx "$OUTPUT_DIR/" && ls "$OUTPUT_DIR"',
    }],
    tools=tools,
)
```

1. **Declare the tool.** Two fixed fields make up the whole definition: `type` chooses the tool version, and `name` has to be `code_execution`.
2. **Keep the container ID.** Whenever Claude runs code, the response has a top-level `container` object holding `id` and an `expires_at` timestamp.
3. **Send the ID back.** The top-level `container` request parameter puts the second request in the same container. Without it, the request starts in a new one. An expired container returns an error instead of being restored.
4. **Copy and list together.** The tool description already tells Claude to share files through `$OUTPUT_DIR`, but Claude never receives the result's `content` list of `file_id` entries. The `ls` output is what confirms the capture, and it belongs in the same command as the copy because each Bash call gets its own empty directory.

The second request can be avoided by asking for the copy and listing up front, in the pattern `python /tmp/make_report.py && cp /tmp/report.pdf "$OUTPUT_DIR/" && ls "$OUTPUT_DIR"`.